Per-message effort on the Claude API changes the effort level for part of a conversation and can keep the prompt cache, under two conditions: the model must accept it, and so must the `thinking` setting that the code sends. If either does not, the API returns a 400. A related case is always safe for the cache: writing `effort` explicitly with the model's default value is treated the same as leaving it out.